**I'm new to the litigation-legal plugin. What will I actually get back when I run the brief-section-drafter skill?**

This skill from Anthropic's claude-for-legal repository produces the brief section in house style, with verification markers such as `[VERIFY]` left inline. In front of it sits a preface called "Drafting Notes," which is addressed to the reviewing attorney and is not part of the brief. The notes open with a work-product header that differs by the user's role, followed by these fields:

- **Theory tie-in:** how the section supports the case theory
- **Authorities relied on:** a list, all of which need Shepardizing
- **Record cites to verify:** the number flagged inline
- **Open questions for the partner:** assumptions that should be confirmed
- **Length:** words or pages versus the house norm